**Can someone paste a complete curl command for pulling Claude Messages API usage on Google Cloud (Anthropic managed)? I keep mangling the path.**

Here is the full call to the Get Messages Usage Report endpoint:

```bash
curl -G https://claude.googleapis.com/v1/projects/$ANTHROPIC_GOOGLE_CLOUD_PROJECT/locations/global/claudeOrganization/invoke/v1/organizations/usage_report/messages \
    -H 'anthropic-version: 2026-10-21' \
    -H "Authorization: Bearer $(gcloud auth application-default print-access-token)" \
    -d 'starting_at=2024-10-30T23:58:27.427722Z'
```

Set `ANTHROPIC_GOOGLE_CLOUD_PROJECT` to your Google Cloud project, and note that `/v1/` appears twice: once before `projects` and once after `invoke`. The bearer token comes from `gcloud`, and `-G` turns `starting_at` into a query parameter. Replace the timestamp with the RFC 3339 time from which you want buckets. The endpoint belongs to the legacy Usage and Cost API; for a new integration, use `GET /v1/organizations/analytics/usage` in the Usage and Cost Analytics API.